**Which agreement covers my Claude for Education account?**

*What contract am I under when I use Claude for Education, and where do I read it?*

Your use of a Claude for Education plan account is governed by the agreement between Anthropic and your university. For details of that agreement, contact your Claude for Education administrator. Don't treat the consumer documents as a stand-in for it: the Anthropic Consumer Terms of Service and Privacy Policy do not apply to use of the Claude for Education plan where Anthropic acts as the data processor. Your university may also have internal policies on using Claude for Education, and those are worth checking alongside the agreement.